**Attention in the Claude Marketplace**

Attention is listed in the Claude marketplace under the tagline "Search, analyze, and act on client conversations." The listing describes it as a connector, meaning a link that a user adds to Claude in order to work with another product from inside Claude. In this case the subject matter is sales conversations, and the connector lets a user search them, analyze them and take action on them directly from Claude.

The listing describes two layers. The first is Attention itself, which gathers the material. According to the listing, Attention performs three jobs:

1. It captures every call and email.
2. It extracts key insights.
3. It syncs that intelligence to the user's other apps automatically.

The second layer is the connector, which brings this conversation record within reach of someone working in Claude. The tagline's three verbs name what that person does there: search, analyze and act.

Attention's listing also states the intended result. It says users can "Turn every customer conversation into structured data, coaching opportunities, and closed deals without leaving Claude." That sentence names three outputs, which are structured data, coaching opportunities and closed deals, and one condition of use, which is that the work stays inside Claude. These outcomes are the listing's own claims about the product, as are the statements about capturing every call and email and syncing to other apps.